A lost certificate authority (CA) on a Claude Enterprise MCP tunnel shows up indirectly. An Owner opens the tunnel from **Organization settings > Tunnels** in claude.ai, looks under **Certificates**, and sees a new CA that setup added, although the install had been working earlier. From that sign you can conclude that the stored CA is gone. The fix is to switch the install to the CA that setup added, a procedure that requires release 3.0.0 or later if the tunnel is a research preview tunnel.